Anthropic can refuse a request to attach an encryption key when the requesting organization has not met two conditions together: its Compliance API is on, and Anthropic has approved it for Access Transparency (the audit record of Anthropic employees viewing an organization's covered content). Meeting only one condition is not enough to rule out a refusal. Both checks belong ahead of the step of attaching a customer-managed encryption key, abbreviated CMEK.